# Troubleshooting: the Help Center article on Claude API pricing shows no numbers

**Symptom.** A developer who wants to know what the Claude API costs opens the Claude Help Center, browses to the Claude API and Console collection, then to Pricing and billing, and selects "How can I learn more about Claude API pricing?" The article contains no price table and no dollar amounts.

**Cause.** Nothing has failed to load. As of its March 16, 2026 date, the article's answer is one sentence, which tells readers to consult Anthropic's pricing page for the most up-to-date prices.

**Fix.** Follow the link in the article to the pricing page and read the Claude API prices there. When someone else asks where the latest API prices can be checked, the pricing page is the answer to give.

**If the question was about something other than price.** The article also links to related Help Center articles, including these:

- "How can I access the Claude API?" for the question of access
- "How do I pay for my Claude API usage?" for the question of payment
- "Can I use the Claude API for individual use?" for the question of use by an individual